**Q: Is it right that Clinical Trial Forecast has a chart meant to tell a weak drug apart from a trial that just got unlucky? And what do the other sensitivity plots show?**

Yes. In the skill's `sim_finalize.md` prompt (anthropics/life-sciences), `epistemic_decomposition.png` is a heatmap of PTS, the simulation's probability of success, by quintile of the true effect × quintile of the control rate, giving the "weak drug" vs "unlucky trial" separation. `pos_sensitivity_curve.png` plots conditional probability of success against the true effect on the primary endpoint. `tornado.png` shows PTS at each key parameter's 10th/90th percentile, sorted by swing. `pts_vs_n.png` plots PTS against a sample-size multiplier, and `endpoint_binding.png` gives each endpoint's success probability and its probability of being the binding constraint.